Spelling stays constant across platforms for a Claude beta, while availability and transport vary: a platform may not accept a given beta at all, and the place where the name goes differs. Microsoft Foundry, Google Cloud, Claude Platform on AWS and the `bedrock-mantle` endpoints of Claude in Amazon Bedrock follow the Claude API and look in a header, whereas Bedrock's InvokeModel API looks in the body. That header is `anthropic-beta`. Join multiple names with commas inside it, since all but one copy of the header is disregarded on Google Cloud.

```
anthropic-beta: mid-conversation-tool-changes-2026-07-01,thinking-binding-controls-2026-08-01
```